Kenji, an operations engineer, is writing one Claude Code skill for deployments and wants to say which environment to target each time he runs it. The skills reference in the claude-code-setup plugin explains how a skill receives that input. A skill is a set of instructions in a `SKILL.md` file that a user can invoke with `/skill-name`. Inside `SKILL.md`, the placeholder `$ARGUMENTS` holds all the arguments passed to the skill as a single string. When Kenji types

```
/deploy staging
```

the value of `$ARGUMENTS` is "staging". He writes the placeholder wherever the instructions need that value, the way the reference's migration example does:

```
Create a migration for: $ARGUMENTS
```

Since `$ARGUMENTS` is all of the arguments as one string, everything he passes after the skill name arrives together in that placeholder.